**Q: My Anthropic telemetry destination reports `invalid address`. That has to mean I mistyped the hostname, right?**

Not necessarily. In the `anthropic_beta_telemetry_destination` data source of the Anthropic Terraform provider, `delivery_health.traces.last_error` describes the most recent failed delivery of spans, and the message `invalid address` covers two cases: a hostname that doesn't exist, and an address that isn't publicly routable. A correctly spelled hostname can still produce it if the address isn't publicly routable.

The other documented example messages are `temporary DNS failure`, `TLS failure`, `timeout`, `connection failure`, `HTTP error (status 503)` and `redirect (status 301)`. These are examples and not a complete list. Anthropic's OpenTelemetry export guide explains the likely cause of each error.